A data scientist at a fisheries agency built a small package of slash commands for her own analyses and wants to load it into Claude Desktop herself. She asks the organization owner whether staff may bring their own.

In Claude for Government, such a package is a plugin, and two settings control whether members can add plugins of their own: **Let members add plugin marketplaces** and **Let members add their own plugins**. Both are off by default. They are listed under Integrations among the available settings.

Before turning either on, the owner should know that plugins members add are separate from the ones administrators add, and they do not appear on the **Plugins** card in the admin portal. If the owner wants the scientist's package listed there, the owner can read it and upload it under **Settings > Config** with **Add plugins**.